Diego, a graduate student in linguistics, has just downloaded a repository of Claude example notebooks onto a new laptop and doesn't know what to type first. The repository is Claude Cookbooks (anthropics/claude-cookbooks), and the Quick Start in its CLAUDE.md file gives the setup in three stages: dependencies, pre-commit hooks and the API key.

```bash
# Install dependencies
uv sync --all-extras

# Install pre-commit hooks
uv run pre-commit install

# Set up API key
cp .env.example .env
# Edit .env and add your ANTHROPIC_API_KEY
```

The first command installs the dependencies. The second installs the pre-commit hooks, which in this repository validate formatting and notebook structure. The third copies the example environment file to `.env`. Copying is not the end of the job: Diego still has to open `.env` and add his `ANTHROPIC_API_KEY`. The same CLAUDE.md says never to commit `.env` files.